Keeping a Zoom authorization code on your own machine during development, without a tunnel or a third-party capture service, is possible even when no redirect endpoint exists. After authorization the browser may fail to load the page, yet its URL still carries `code` and `state`, which are pasted by hand into Claude or the terminal. That manual step recurs on every run, and nothing exchanges the code or refreshes tokens automatically. The Zoom plugin's OAuth guide offers this as the `localhost` option, with an example redirect of:

```text
http://localhost:3000/oauth/zoom/callback
```